A body of 1,500-2,000 words, lean and written in imperative form, is the target for a SKILL.md file in the plugin-dev toolkit's workflow for new Claude Code plugins. The same file carries references to supporting files and a description written in the third person that contains specific trigger phrases. Before writing, Claude is to collect concrete examples of use, plan the `scripts/`, `references/` and `examples/` resources, and create the directory `skills/<skill-name>/`. Afterward the skill-reviewer agent is used for validation. These steps make up the skills procedure in Phase 5 of `/plugin-dev:create-plugin`.